**Design and build in the Webflow plugin for Claude**

The Webflow plugin for Claude has a "Design and build" capability with three parts. It can create responsive pages, it can build reusable components, and it can manage variables. In Webflow, the visual platform for building and running websites, those variables hold a site's colors, fonts and spacing. The capability appears in the plugin's listing on the Claude marketplace.